Knowing that a deployment is "on Google Cloud" isn't enough to pick the beta header for redeeming a Claude refusal's credit token. The deciding detail is the manager. When Anthropic manages the offering, any of the Claude API's four headers qualifies: `fallback-credit-2026-07-01`, `server-side-fallback-2026-07-01`, `fallback-credit-2026-06-01` or `server-side-fallback-2026-06-01`. When Google manages it, the list shrinks to Amazon Bedrock's pair, `fallback-credit-2026-07-01` and `fallback-credit-2026-06-01`. Each header enables fallback credit, the Messages API beta for lower-cost retries on another model.